Before telling the Owner to revoke an old credential, an engineer at a food delivery company wants proof that nothing still depends on it. His courier-support tool uses a Claude Enterprise MCP tunnel on Helm, and he has just pointed the install at a new Secret that he created for the connect token.

He can ask Kubernetes which Secret each gateway pod reads for its `TUNNEL_TOKEN` environment variable:

```bash
kubectl -n mcp-tunnel get pods -l app.kubernetes.io/instance=mcp-tunnel,app.kubernetes.io/component=gateway \
  -o jsonpath='{..env[?(@.name=="TUNNEL_TOKEN")].valueFrom.secretKeyRef.name}'
```

The replacement continues only if the output holds the new Secret's name and no other. Seeing the old name means a pod still reads the old Secret, and an install disconnects when its token is revoked. If the install has a name other than `mcp-tunnel`, that name goes in the command instead.